**Running breakout rooms from code in Zoom Client View**

Splitting a meeting into rooms with the Zoom Meeting SDK Web Client View involves seven methods on the global `ZoomMtg` object. A list of named rooms goes to `createBreakoutRoom`. Opening them is `openBreakoutRooms`, and closing them is `closeBreakoutRooms`. Entering a room by its `roomId` uses `joinBreakoutRoom`, exiting uses `leaveBreakoutRoom`, and sending a user to a given `roomId` uses `moveUserToBreakoutRoom`. Their status is read with a `success` callback passed to `getBreakoutRoomStatus`.

```javascript
// Create breakout room
ZoomMtg.createBreakoutRoom({
  rooms: [{ name: 'Room 1' }, { name: 'Room 2' }]
});

// Open breakout rooms
ZoomMtg.openBreakoutRooms({});

// Join breakout room
ZoomMtg.joinBreakoutRoom({ roomId });
```